Thirty-five minutes versus 3 weeks is the comparison behind an "800x faster" figure in one of Anthropic's customer case studies. The 3 weeks is the time human experts took on a wearable bioinformatics analysis, and the 35 minutes is the time an AI agent took. That agent is Biomni, which Stanford researchers built on Claude to automate biomedical research workflows.